A cleanup script at a sheet-music marketplace walks through the company's Claude Platform setup and gives everything a tidy "Prod - " or "Dev - " label. One entry keeps refusing its new label, and the developer starts hunting for a bug.

That entry is the default workspace. Workspaces organize API usage within an organization, and every organization has one default workspace that cannot be renamed, archived or deleted. It has a `wrkspc_` ID like the others, and Update Workspace accepts that ID but rejects a new name. To confirm, pass the ID to Get Workspace with an Admin API key: the default workspace comes back with `"name": "Default"`. The script should skip it. List Workspaces includes it only when the request passes `include_default=true`. For traffic that needs a descriptive label, create an additional workspace.